`source_ref` and `reading_basis` are two fields on a `specs` entry in the claude-for-manufacturing intake form contract, and `quote-build` treats their absence differently. With no `source_ref`, it blocks that spec, because an unsourced tolerance is an inference, not a requirement. With no `reading_basis`, it only degrades: the tolerance is treated as unverified and listed for the estimator at Gate 3, where the design, tolerance reading and operation list are confirmed. This entry from the worked example has both fields:

```yaml
specs:
  - { characteristic: "true position, 4x mounting holes", nominal: "0.0005 in", tolerance: "max", reading_basis: printed_callout, source_ref: "4471-B-drawing.pdf:p2, view A, zone C4" }
```